Buried in the config file of a board-game rules explainer are two model names. The primary is `claude-opus-5-6`, and the backup that takes over declined requests is `claude-opus-5-5`. A search-and-replace moves the primary to `claude-fable-5-2` and leaves the backup alone.

The backup also has to change. Claude Fable 5.2 has its own set of permitted fallback targets, the models allowed to receive its declined requests. When migrating from Claude Opus 5.6, code that names `claude-opus-5-5` as a fallback model must replace it with one of those targets. An explicit `fallbacks` list should contain only models that are permitted for Claude Fable 5.2.

Naming no model is another option. `fallbacks: "default"` retries on the model Anthropic recommends for the refusal category. It is in beta on the Claude API and Claude Models on Google Cloud (Anthropic managed) and needs the `server-side-fallback-2026-07-01` beta header.